**Worked Example: Two Investors Using Aura Intelligence's Reports**

Aura Intelligence offers workforce insights built on Claude in Amazon Bedrock. Its Reports feature lets a client create a personalized data set and receive it on a personalized schedule. Setareh Lotfi, technical leader at Aura, noted that "Private equity funds have a very different use case than a hedge fund," and said the feature keeps both updated. Two hypothetical clients illustrate the difference.

**A private equity fund.** Suppose a fund is closely monitoring a small set of companies. It would define a data set covering those portfolio companies and choose how often the report arrives.

**A hedge fund.** Suppose another client is looking for macro industry trends. Its data set would cover industries, delivered on a schedule of its own choosing.

Behind both cases is Aura's Claude-powered solution. According to Anthropic's case study, that solution handles:

- automated report generation
- real-time analysis of hiring and exit patterns
- anomaly detection in workforce trends
- sentiment analysis of company reviews
- title classification across industries with context preservation
- multilingual data processing and translation

One measure matters especially to investors like these. The case study reports that Aura lowered its unclassified data rates to under 8% across industries with Claude in Amazon Bedrock, and it calls this a crucial metric for customers whose significant financial decisions rest on Aura's insights.